**We don't want Claude sending mail or touching inbox rules from people's work Outlook. Which permissions do I pull?**

Revoke three permissions for Claude's Microsoft 365 connector in the Microsoft Entra Admin Center: `Mail.Send`, `Mail.ReadWrite` and `MailboxSettings.ReadWrite`.

With those removed, the connector is blocked from:

- sending and forwarding email
- working with drafts
- moving or labeling messages
- changing categories, inbox rules and automatic replies

These are the permissions the connector now requests for sending and organizing email on work or school accounts. Because some Microsoft Graph permissions overlap and your tenant's grant may include others, review the grant as well.